**We suspect someone is misusing Claude's Microsoft 365 connector. How do we cut it off?**

You have four methods, at different levels. An individual user can disconnect through Customize > Connectors. At the admin level, on Team and Enterprise plans, an Owner can disable the connector in Claude organization settings, which affects all team members. The other two happen in Microsoft Entra Admin Center: revoke specific permissions to remove only certain capabilities, or revoke all permissions to withdraw access at the tenant level. The first two are done in Claude, and the last two on the Microsoft side.